**Q: Where do I run Claude Duet, and am I right that it counts against my normal Claude usage?**

Yes, you're right about usage. Anthropic states that Claude Duet, its app in which Claude acts as a proactive agent, uses the same usage limits as the rest of Claude. As for where to run it, there are three places. Claude Duet is available as a standalone app on iOS, as a standalone app on Android, and on claude.ai. The shared limits shape how the app works: Anthropic says Claude Duet checks connected accounts every few hours because checking nonstop would use up a plan's limits much faster.